**Rockhopper in the Claude Marketplace: An Overview**

Rockhopper is one of the listings in the Claude marketplace on claude.com, where it can be added with an "Add to Claude" button. The company describes its product as "the audit trail and governance layer for every file your team and your AI touch." An audit trail, in this setting, is the record of a file's versions, the changes between them and their approval status.

The part that works with an AI assistant is called Rockhopper MCP. It links a team's governed spreadsheets, presentations and documents to the assistant. While the user works on something else, the assistant can retrieve three things about a critical file: its latest version, its change history and its approval status.

Two limits define the scope of the connection. First, it works on files that have been enrolled in a Rockhopper workspace, and those files come from Microsoft OneDrive, SharePoint or Google Drive. Second, Rockhopper does not edit cell data or formulas directly.

Rockhopper explains its value by contrast with the manual routine of digging through folders and asking colleagues to confirm what is current. By the company's account, the AI fetches the right version and its full history automatically, which removes the need to switch tabs to find out "which version is final" or "who changed this number." Rockhopper says that the user stays focused on the work and knows exactly where every number came from.